Following a merger, platform engineer Kofi supports two teams, one building on Jenkins and the other on GitLab CI. He wants security scanning in both pipelines and would rather not write each configuration by hand.

The NightVision plugin, listed in the Claude plugin marketplace, includes a CI/CD Integration skill that generates pipeline configurations. It supports six systems: GitHub Actions, GitLab CI, Azure DevOps, Jenkins, BitBucket and JFrog. Both of Kofi's systems are on that list. NightVision itself is a DAST (Dynamic Application Security Testing) and API Discovery platform for web applications and REST APIs.

Kofi installs the NightVision CLI, authenticates with his API token and invokes the skill with `/ci-cd-integration`. The listing's own example prompt for this task is "Add NightVision scanning to my GitHub Actions pipeline".